Putting a host on the allowlist doesn't yet give any agent its tools. In self-hosted Claude Managed Agents, allowing the Model Context Protocol (MCP) host and applying the settings change permit the connection, and the agent still needs to be given the server's URL. HTTPS is mandatory for that URL unless the host is a loopback address. The feature that adds the URL to the agent is the MCP connector.